**Surely context editing is generally available on the newer models by now? I was about to drop the beta header for claude-opus-5-6.**

Keep the header. Context editing is in beta on every model, `claude-opus-5-6` included, and it requires this beta header value:

```text
context-management-2025-06-27
```

Context editing is the Claude API feature that clears selected content, such as old tool results or earlier thinking blocks, from a growing conversation history. Beta headers give access to experimental features and new model capabilities before they become part of the standard API. The requirement doesn't change with the model: requests to `claude-sonnet-5-6` or `claude-haiku-4-5-20251001` need the same header.